An accountant who scripts her own reports, Olga works on a Windows PC and wants Claude Code running directly on it. Once it starts, she also has to find the keys that switch modes, such as entering plan mode.

Claude Code added native Windows support in version 1.0.51 (July 11, 2025), and that release required Git for Windows. The mode-switching shortcut on Windows then changed twice. Version 1.0.54 (July 19, 2025) made mode switching use alt + m and got plan mode rendering properly. Version 1.0.56 (July 23, 2025) enabled shift+tab for mode switching, but only on versions of Node.js that support terminal VT mode.

For those July 2025 releases, Olga's checklist was to install Git for Windows, use alt + m, and expect shift+tab to work from 1.0.56 only if her Node.js version supported terminal VT mode.